An application that has registered an OpenTelemetry tracer provider can have its Claude API calls appear there as spans. The beta Anthropic Rust SDK produces a span for each request and emits it to that registered provider. This behavior depends on a Cargo feature, which is an optional part of the crate that you enable:

```bash
cargo add anthropic --features opentelemetry-0_33
```

The feature that adds the spans is called `opentelemetry-0_33`.